**Q: Our task queue already re-runs failed jobs, so the Anthropic Python SDK's own retrying doubles up. Can I switch it off? One script outside the queue should still try harder, though.**

Both needs are handled by `max_retries`. A value of `0` disables the SDK's automatic retries, which otherwise default to 2. Set it on the client that the queue workers use:

```python
client = anthropic.Anthropic(max_retries=0)
```

For a call that should be more persistent, override the count through `with_options()`, which affects that single call and leaves the client unchanged:

```python
client.with_options(max_retries=5).messages.create(
    model="claude-opus-5-6",
    max_tokens=1024,
    messages=[{"role": "user", "content": "Hello"}],
)
```

Other Claude API requests on `client` continue to run without retries.